A backend developer finishes a plan with several numbered feature claims, and two closing branches are left that should not carry a number. He also wants a sentence near the top to jump to a claim buried deep in the tree, which may be collapsed when someone clicks.

The html-plan plugin handles both needs with attributes on `doc-claim`, the element for one claim in the plan's tree. `aux="shared"` and `aux="scope"` mark the two unnumbered last branches, so they sit at the end without a number.

For the jump, he gives the target claim an `id` and links to it with an ordinary anchor of the form `<a href="#id">`, using that claim's `id` after the `#`. A collapsed target is no obstacle: a link into a closed claim opens the way to it, so the reader lands on the claim itself.